A Claude Code session may hand Claude a denial that opens with "Permission for this tool use was denied. It requires approval, and this session has no approval surface". Although the wording mentions approval, nobody is being asked for it, and nothing is waiting on an answer. The call needed approval and was refused instead of being put to you. This denial is among the messages produced by `permissions.denyInsteadOfPrompting`, a Boolean setting that requires Claude Code v2.1.319 or later and is read from user settings, managed settings, or `--settings`.